A contributor revives an old example that calls `claude-sonnet-4-5`, and the review on his pull request says the name has to change. The rule comes from the `model-check` command in anthropics/claude-cookbooks, which treats a model as retired or deprecated when the model-deprecations page lists it as Retired or Deprecated. The command's examples are any `claude-3-*` ID, `claude-opus-4-0`, `claude-opus-4-1`, `claude-sonnet-4-0` and `claude-sonnet-4-5`.

Claude is told to flag such references as must-fix, and the command gives the reason: "requests to it fail now or will after the retirement date". An example that names one of these models is either broken already or due to break once that date passes. This is stricter than the handling of superseded models, which are still served and usually draw a recommendation to update.